**`ActionResult` and its `components` field**

`ActionResult` is the TypeScript type that an action handler returns in the claude-agent-sdk-demos email agent. The UI state and components design gives it a new optional field, `components`, an array of `ComponentInstance` objects to render. Only `success` and `message` are required, while `data`, `suggestedActions` and `refreshInbox` are optional.

```typescript
interface ActionResult {
  success: boolean;
  message: string;
  data?: Record<string, unknown>;
  components?: ComponentInstance[];
  suggestedActions?: ActionInstance[];
  refreshInbox?: boolean;
}
```